**Q: What can the litigation-legal `/claim-chart` skill map elements against, and which part of the result should I read first?**

The skill, found in Anthropic's anthropics/claude-for-legal repository, calls the thing being mapped against the "target." A target can be an accused product, prior art, an evidence corpus, or a chart under review. Each cell in the mapping is pin-cited. Read the list of what's missing first, since the skill names it the priority output. Its name depends on the mode: a civil element chart produces a gap list, and a patent claim chart produces a needs-evidence list.